A tester named Siobhan needs fake data for a dashboard that displays a bank's permission groups from Claude Enterprise. Her placeholder records use identifiers such as "group1" and "roleA", which look nothing like real output.

The example response of the Claude API's List RBAC Groups endpoint, `GET /v1/organizations/rbac_groups`, gives her realistic values. It shows a group whose `name` is "Engineering", whose `type` is `"rbac_group"` and whose `source_type` is `"direct"`. The group's `id` starts with `rbac_group_`, and its `role_ids` array holds one ID that starts with `rbac_role_`. These fields appear as follows:

```json
{
  "id": "rbac_group_012rppKaSVsmTo6NqRDXQXNF",
  "name": "Engineering",
  "role_ids": ["rbac_role_016J8xVtKpDq3Wy9ZmN2hR4s"],
  "source_type": "direct",
  "type": "rbac_group"
}
```

Siobhan models her fixtures on this record, with one prefix for group IDs and the other for role IDs. The live RBAC Groups API is available to Claude Enterprise organizations only.